**Does role recovery differ between Terraform and CloudFormation?**

*We run two Amazon S3 buckets for Enterprise Frontier Safeguards (EFS, beta), one deployed each way, and a script removed Anthropic's access to both.*

The goal is shared, since the IAM roles must come back exactly as they were, but the methods differ.

For the Terraform bucket, rerun the apply command from the header of that bucket's Terraform file. Use the same folder as before, with the same region and values. If you no longer have the folder, contact your Anthropic account team at once.

For the CloudFormation bucket, leave the stack alone. Don't delete it, don't update it, and don't create a second stack for that bucket. Contact your Anthropic account team at once instead.